From 2000+ tokens down to 50-100 tokens: that is the reduction in order data reaching the main agent in an illustration Anthropic published on January 23, 2026. When one agent both looks up a customer's orders and diagnoses a technical problem, the unneeded history stays in its context, diluting attention and lowering answer quality. Delegating retrieval to an order lookup agent that reads everything and passes back a summary keeps the main context focused. Anthropic offers this customer support scenario as its example of context protection in "Building multi-agent systems: When and how to use them."